**Kebab-case names for plugin components**

Kebab-case, meaning lowercase words joined by hyphens, is the naming convention for component files in a Claude Code plugin. Anthropic's plugin-structure skill applies it in three ways. Commands are `.md` files whose name becomes the slash command, so `code-review.md` yields `/code-review`. Agents are `.md` files named for their role, such as `test-generator.md`. Skills take kebab-case directory names, such as `api-testing/`.